A script that stops after its first response may miss part of a Claude usage or cost report. With `limit=7` over a month-long range, the reply can include the following:

```text
"has_more": true, "next_page": "page_xyz..."
```

That signals remaining data, so the script repeats the same request with `limit=7&page=page_xyz...` and keeps looping until `has_more` comes back `false`. This is the pagination scheme of the legacy Usage and Cost API, shared by its usage endpoint (`/v1/organizations/usage_report/messages`) and its cost endpoint (`/v1/organizations/cost_report`) for Claude Console organizations.